**Fixing a generated test by hand**

A technical writer named Mei let Claude generate tests for her style-guide plugin in Claude Code. One test's request is worded awkwardly, and she assumes she must regenerate the whole set to correct it.

She can simply edit it. The cases written by `claude plugin eval init` (Claude Code v2.1.269 or later) are plain files that she can open, change, and add to. An eval case is a directory under the plugin's eval directory, `evals/`, holding a `prompt.md`, a `case.yaml`, or both files.

Mei opens that case's `prompt.md`, rewrites the request, and saves it. To add a new case, she creates another directory containing one or both of those files, along with at least one grader (a pass/fail check on the result), since a case with no grader fails to load. Then `claude plugin eval .` from the plugin root runs everything.